Two complaints reach a help desk lead at a housing authority. A new hire is in the right directory group but doesn't appear in Claude for Government, and a longtime caseworker was added to a mapped group but stayed on her old level of access.

Both symptoms fit a full seat tier, the named level that determines models and usage limits. If a new person's mapped or marked tier is full, provisioning doesn't add them yet. An existing member whose mapped tier is full keeps their current tier or stays **Unassigned**.

Provisioning tries both people again at each full reconciliation, the pass that re-evaluates users, and when the directory updates their entry. Changing seat allocations or group mappings starts a full reconciliation, so adjusting the allocation to give the tier free seats also triggers the retry.